**Q: Can one agent in Claude Managed Agents farm work out to others? And I'm guessing the dynamic workflow stuff is opt-in?**

Delegation is supported, but your guess about opting in is wrong for the `multiagent_20261001` type. In Claude Managed Agents (beta), the agent's `multiagent` field lets it hand work to other agents in two ways: as subagents or in dynamic workflows. The same field can optionally let the agent consult an advisor model. When you use the `multiagent_20261001` type, dynamic workflows are enabled by default and stay on unless you disable them. If you want subagents without dynamic workflows under that type, you have to turn the workflows off yourself. The field is optional, and an agent created without it comes back with `"multiagent": null`.